**Ticket thread: running agent tools on our side of the network**

**Request (application developer).** Our build agent uses Claude Managed Agents. It has to run compilers that are installed on our own machines, and it has to query an MCP server that exists only on the internal network. We buy through Claude Platform on AWS. Is this one feature or two?

**Reply (platform engineer).** It is two, and they solve separate problems.

Running the compilers is a question of where tool execution happens. Self-hosted sandboxes became available for Claude Managed Agents on May 19, 2026 as an alternative to executing tools in Anthropic's infrastructure. For us the date that counts is May 29, 2026, when they reached Claude Platform on AWS.

Reaching the internal server is a question of connectivity. MCP tunnels launched on May 19, 2026 to connect to MCP servers in a private network. Note the status: it launched as a research preview.

**Follow-up (cloud administrator).** What should I review on the IAM side?

**Reply (platform engineer).** The May 29, 2026 release for Claude Platform on AWS introduced new IAM actions and a managed policy named `AnthropicSelfHostedEnvironmentAccess`. Self-hosted sandboxes were one of three Claude Managed Agents features in that release. Webhooks and multiagent orchestration were the other two, so review the new actions with all three in mind if the team expects to adopt them later.

**Resolution.** The ticket was split. One task covers a self-hosted sandbox and the IAM review. A second task evaluates MCP tunnels for the internal server and is labeled as depending on a research preview.